Someone who belongs to two Claude Console organizations makes two choices in the browser during a first CLI sign-in: the organization, then the workspace. A member of a single organization chooses only the workspace. The outcome in both cases is a Claude API access token for that workspace, kept on the computer by the `ant` CLI. The command that opens the browser and begins this is `ant auth login`.